**Changing the rules during a long tabletop campaign**

In a text-adventure app, Claude Opus 5.6 plays the game master, and players resume the same story over many sessions. The developer wants shorter combat descriptions for everyone starting tonight. His plan is to overwrite the system prompt string that gets sent with every request, including campaigns already in progress.

For ongoing campaigns, that plan is risky. Editing the system prompt partway through a Claude Opus 5.6 conversation can fail the Claude API's prefix check and return a 400 error.

He should split the rollout in two:

- **Campaigns that begin after the change** get the revised system prompt.
- **Campaigns already underway** keep their original system prompt, and the instruction about shorter combat descriptions is added in a new message.

To make this work, his app needs to remember which system prompt each campaign started with.